**Sonnet 5 and Sonnet 5.6 have the same base price, so they're basically interchangeable, right?**

The base price is equal, but four things separate the two models. First, adaptive thinking, where the model decides how much to think, is always on in Claude Sonnet 5.6; on Claude Sonnet 5 it is on by default. Second, the `effort` parameter on the Claude API defaults to `medium` on Sonnet 5.6 and to `high` on Sonnet 5. Third, the reliable knowledge cutoff is October 2026 for Sonnet 5.6, compared with January 2026 for Sonnet 5. Finally, prompt cache reads are billed at 5% of the base input price on Sonnet 5.6, half the 10% rate that Sonnet 5 charges.